**What does the JSON look like when I list RBAC roles? Bare array or wrapped?**

I'm writing a parser before I've made my first request to the Claude API's List RBAC Roles endpoint.

**Answer:** It's wrapped. `GET /v1/organizations/rbac_roles` (beta organization API, available to Claude Enterprise organizations only) returns an object with three top-level fields:

- `data`: an array of BetaRBACRole objects, one for each role on the page.
- `has_more`: a boolean that tells you whether more results exist beyond this page.
- `next_page`: an opaque cursor for the following page, passed as the `page` parameter on the next request.

Make `next_page` nullable in your parser, since its type is string or null.